A follow-up prompt on Claude.ai can shift the tone and complexity of content that Claude has already repurposed. After reviewing the output, a user might write: "This carousel copy feels too technical for my audience. Rewrite it for everyday users who want main takeaways, not intricate details." Claude adapts its writing style across technical, professional and general audiences, and the user does not need to list every individual change.